**Channel and workspace objects in the Claude Tag API**

A channel object in the Claude Tag API (beta, Claude Enterprise organizations only) contains the channel's IDs, its settings, the sources of those settings, and when it was set up and last changed. Its JSON has `type` equal to `slack_channel`, and its `slack` field holds Slack's own `workspace_id` and `channel_id`. A workspace object has the same fields, with two differences in content: `type` is `slack_workspace`, and `slack` holds `workspace_id` alone.